Directory groups, in the tenant view of the Claude for Government web portal, shows the agency's groups after the first directory sync (SCIM provisioning) has run. On the same page, a list holds synced people who are not yet linked to an account. To get the first sync going, the administrator opens the identity provider's provisioning settings, pastes in the SCIM base URL and the token from Claude for Government, chooses which users and groups to sync, and turns provisioning on.